A live look back at what had shipped, with an account of what each change means for an organization's admins and users, was the offer behind a one-hour webinar from the Anthropic product team. Anthropic set it for 1:00 to 2:00 PM PT on November 19, 2026, and named it "Claude Rearview Roadmap Review: November 2026".